Users of a knitting-pattern calculator now want Claude to edit saved pattern files and run shell commands, yet the app's sandbox handles only Python. Its tool definition names the type `code_execution_20250522`.

That type is an older, Python-only version of the Claude API's code execution tool. It is not one of the three current versions, and Anthropic documents how to migrate from it under "Upgrade to latest tool version."

The current versions build on one another. `code_execution_20250825` supports Bash commands and file operations, which is what the knitters asked for. `code_execution_20260120` adds REPL state persistence and programmatic tool calling (sandbox code calling other tools), neither available on Claude Haiku 4.5. `code_execution_20260521` is the latest and shares that runtime. None needs an `anthropic-beta` header. Upgrading also matters because older tool versions aren't guaranteed to stay compatible with newer models.